Marta's team keeps a spreadsheet listing which arguments of their Model Context Protocol (MCP) tools get copied into HTTP headers for routing. Every code review means flipping between that list and the tool definitions.

The `x-mcp-header` extension removes the second list. Defined in SEP-2243 (created 2026-02-04, for MCP's Streamable HTTP transport), it marks a tool parameter to be mirrored into an HTTP header, and it is written directly inside that property's JSON Schema, not in a separate metadata field outside the schema:

```json
"region": {
  "type": "string",
  "x-mcp-header": "Region"
}
```

Anyone reading the `region` property sees immediately that it will be mirrored, with nothing to cross-reference. Marta can move each spreadsheet row into the matching property of the tool's `inputSchema`. The proposal is preserved as the accepted design; authoritative requirements are in the current MCP specification.